`end_turn` and `requires_action` are two values of `event.stop_reason.type` on a `session.status_idle` event in Claude Managed Agents (beta), and a client treats them differently. At `end_turn`, the turn is over. At `requires_action`, a tool call is still waiting on the client, so the program continues reading the stream. This Python loop over an open session `stream` exits only in the other cases:

```python
for event in stream:
    match event.type:
        case "session.status_idle":
            if event.stop_reason.type != "requires_action":
                print(f"Session idle: {event.stop_reason.type}")
                break
```